**Protecting leave, investigation and expansion records**

Privileged and sensitive personnel information sits in three kinds of files kept by Anthropic's Employment Counsel Plugin (`employment-legal`, in anthropics/claude-for-legal): the leave register, the investigation logs and the expansion trackers. For that reason the folder holding them should have backups and access controls. Its location does not depend on the plugin version, so updating the plugin does not remove the records. The folder is:

```
~/.claude/plugins/config/claude-for-legal/employment-legal/
```